**Will our running MCP tunnels drop now that Owners see "Creating tunnel tokens is turned off for this organization"?**

That message concerns new tokens. In Claude Enterprise, MCP tunnel connect tokens and setup tokens follow the organization's setting for allowing new API keys. When new API keys aren't allowed, neither kind of token can be created, and Owners see that message in claude.ai.

Tokens that were already issued keep working until they expire, which gives you a deadline and not an immediate outage. Ask your Anthropic account team how to allow new API keys, and do it before a connect token expires. Until the setting changes, any setup error whose fix is to run setup with a new setup token is blocked too.